**Checking ZDR eligibility for private MCP server access**

Zero data retention (ZDR) does not extend to the Claude Platform feature that reaches Model Context Protocol (MCP) servers inside a private network. That feature, MCP tunnels, is a research preview marked not eligible for ZDR. To learn where the data-flow boundary lies and which subprocessor is involved, consult the tunnels security model. It identifies Cloudflare as the subprocessor and lists the metadata Cloudflare sees, including connection timing, byte-volume and the tunnel's `*.tunnel.anthropic.com` subdomain.